Claude Design, Claude in Slack, and Claude Academy escape a Claude Enterprise organization's IP restriction, as do artifacts shared outside the organization. A user on an unlisted network does lose organization access in Claude on the web, desktop, and mobile, in Claude in Chrome, Cowork, Remote Tools, and the Office add-ins, and in Claude Code when signed in with a Claude account, along with those apps' connectors and other artifacts. That boundary defines the scope of the Enterprise IP allowlist, which is in beta.